**Reading the choices of a Jira select-list custom field**

The allowed choices for a select-list custom field in Jira Cloud depend on a context, the grouping of projects and issue types that the field covers. For that reason, as the jira plugin in Anthropic's claude-tag-plugins repository documents, the lookup takes two requests. The first obtains a `contextId` from `GET /rest/api/3/field/{fieldId}/context`. The second inserts that value into `GET /rest/api/3/field/{fieldId}/context/{contextId}/option`, which answers with the options for that particular context.